**Where do I rotate the signing secret for a Managed Agents webhook? I searched the SDK for a method and came up empty.**

Rotation happens in the Console. Open **Manage -> Webhooks**, the same page where Managed Agents webhook endpoints are registered, and rotate the secret there.

Your search found nothing because there is no programmatic endpoint-management API yet: registering an endpoint is Console-only. The SDK's part comes on the receiving side, where `client.beta.webhooks.unwrap()` verifies each delivery's signature and returns the parsed event. That method reads the `whsec_` secret from the `ANTHROPIC_WEBHOOK_SIGNING_KEY` environment variable, so that variable has to hold the endpoint's secret for verification to pass.